An IT helpdesk lead at a design agency wonders how many colleagues use Claude from their wrist. He was about to send a survey asking who has set it up on a smartwatch.

The activity feed of the Compliance API already records those sign-ins. `GET /v1/compliance/activities` returns an `apple_watch_login_succeeded` activity (the `AppleWatchLoginSucceeded` object) when a user's Apple Watch was signed in to Claude through the Claude app on their iPhone.

```
GET /v1/compliance/activities?activity_types[]=apple_watch_login_succeeded
```

The object has no watch-specific fields. It carries an `actor` along with the optional `id`, `created_at`, `organization_id` and `organization_uuid`. A page can hold fewer than `limit` activities while `has_more` is `true`, so his count is complete only after he has paged until `has_more` is `false`.